A diligence lead has approved the columns for a contract grid after a small trial and now asks how the rest of the pile gets processed, and what will sit behind each answer.

In the `corporate-legal` plugin of Anthropic's `anthropics/claude-for-legal` repository, the `tabular-review` skill follows its sample run with a step it calls fan out. One sub-agent is assigned to each document, and the sub-agents work in parallel. Every cell they fill carries four parts: a value, a state, a verbatim quote from the document, and the location of that quote.

Once the rows are in, the skill runs a normalization pass. Its job is to flag outliers and inconsistencies in the results before the output files are written.